**Build tools of the Expo connector**

The Expo connector on the Claude marketplace lists six tools whose names start with `build_`:

- `build_run`
- `build_cancel`
- `build_info`
- `build_list`
- `build_logs`
- `build_submit`

They accompany the connector's Builds and submissions feature, which starts, cancels and inspects cloud builds, reads build logs and submits to the App Store and Google Play. Submitting needs an Apple or Google developer account connected on expo.dev.